Each time a mobile-games publisher signs another studio, someone builds that studio's workspace by hand. An engineer wants automation to handle it, but the existing deploy identity was created with default settings and has only workspace-level access.

On the Claude API, a Workload Identity Federation profile can manage organization resources through the Anthropic Terraform provider, within federation's permissions and constraints. Two conditions have to hold together. The profile's federation rule must grant the `org:admin` scope. The service account that the rule targets must have `organization_role` set to `admin`, because `developer`, the default, falls short.

The engineer creates the `org:admin` rule in the Claude Console, points it at an admin service account, and names that rule in the job's profile. If the rule's issuer is also managed in Terraform, later changes to that issuer are made in the Claude Console.